Picking a model by family for an agent that runs on a cron cadence gives these options. Opus covers claude-opus-4-5-20251101, claude-opus-4-6, claude-opus-4-7, claude-opus-4-8, claude-opus-5, claude-opus-5-5 and claude-opus-5-6. Sonnet covers claude-sonnet-4-6, claude-sonnet-5, claude-sonnet-5-5 and claude-sonnet-5-6. Haiku offers claude-haiku-4-5-20251001 and claude-haiku-5-5. Fable offers claude-fable-5, claude-fable-5-1 and claude-fable-5-2. Mythos offers claude-mythos-preview, claude-mythos-5, claude-mythos-5-1 and claude-mythos-5-2. All of them are supported by scheduled deployments, a beta feature of Claude Managed Agents.